**Falling back to one connection at a time**

Ending every connection on a heavily linked user profile may take more than one call in Claude Platform OAuth (beta). If the profile holds more connections than one request to `https://auth.claude.com/v1/oauth/revoke` can handle, the `user_profile_id` call is refused, possibly after some connections have already ended. The error value is `invalid_request`. Finish the job with separate revocation requests, each carrying the `connection_id` of a remaining connection.